**An object first, strings afterward**

Streaming a tool call from the Claude API involves two needs: marking where the input sits in the content array, and delivering the input as it is produced. An empty object meets the first need and a run of string fragments meets the second. Seeing an object followed by strings is therefore intended behavior, with or without `eager_input_streaming`, the field that enables fine-grained tool streaming. The slot marker is the initial `input: {}` of the `tool_use` block, and the strings that build the value are the `partial_json` fragments.